Over the years, a telecom carrier's organizations on Claude Platform have joined several Anthropic access programs, among them the Cyber Verification Program. A developer adding a network-configuration reviewer for staff keeps a spreadsheet of these memberships and is unsure whether the safeguards program clashes with any of them.

Enterprise Frontier Safeguards (EFS), which is in beta, can't be combined with some Anthropic access programs. The Cyber Verification Program is not one of the conflicts: EFS can be combined with it. For the other entries in the spreadsheet, the developer should not guess. The step to take is to tell the company's Anthropic account team or Anthropic support (https://support.claude.com/en/articles/9015913-how-to-get-support) which programs its organizations use, before applying in Anthropic's Verification Portal.